**Q: When during rollout should I flip the advisor's `model` to `claude-mythos-5-2`? We run a Claude Fable 5.2 executor and some sessions last hours.**

Apply it to new conversations only. With the advisor tool (beta), the advisor's `model` sits in a tool definition, so setting it to `claude-mythos-5-2` or `claude-fable-5-2` is an edit to `tools`. Claude Fable 5.2 runs a prefix check on each request to catch mid-conversation edits like this one. A request that sends earlier thinking blocks back after the change fails the check and returns a 400 error.

The exception is setting `thinking.block_binding.prefix_mismatch_behavior` to `"drop_block"`, with the `thinking-binding-controls-2026-08-01` beta header. That drops the affected reasoning and can raise output tokens, so treat it as a stopgap.